Lucia, who owns an expense-approval agent, wants a cheap model to handle routine reports and ask a stronger one for help on tricky ones.

The advisor tool on the Claude API matches that design: a cheaper driver model runs the loop and consults Opus. Savings are not guaranteed. In the Claude Cookbook's cost eval (August 9, 2026), advisors recovered some of the cheaper drivers' misses, but neither pairing beat cached Sonnet at medium effort, which scored 10/10 at about $0.050 per task. Low-effort Sonnet with an Opus advisor scored 8/10 twice, at $0.0754 and $0.0498. Haiku with an Opus advisor scored 9/10 and 7/10, at $0.1266 and $0.0952.

Without a cheap signal to gate the consult on, the driver has to recognize hard cases itself. Lucia should look for such a signal in her data and compare the pairing against one mid-tier model over several trials.